**Q: What does `by_tenant_admin: true` mean in Claude for Government audit events? I assumed it flags anything a tenant admin does.**

Its meaning is narrower than that. The Claude for Government Compliance API sets `by_tenant_admin: true` on `user.role_changed` or `user.seat_tier_changed` events when two conditions both hold: the tenant administrator who acted isn't a Primary Owner of the organization, and the change is one that an Owner can't make. Granting the Primary Owner role is an example of such a change. In every other case the field is absent from the event, so your parser should treat it as optional and shouldn't expect a `false` value.